The release notes of the Claude API Go SDK are the place to confirm that a typed `anthropic.ModelClaude*` constant exists for a current Claude model. These constants are named model values shipped with the SDK, and they lag model launches, so a given release may lack the one a program expects. Check the notes before writing code that depends on such a constant. A plain string id, as in `Model: "claude-opus-5-6"`, avoids the question entirely.